**Changing, clearing and listing a plugin's installation settings from Rust**

A single installation setting of an organization plugin is addressed by `{target}` in the path `/v1/organizations/plugins/{plugin_id}/installation_settings/{target}`. A `POST` there changes it and yields `BetaPluginInstallationSetting`, while a `DELETE` there yields `BetaDeletedPluginInstallationSetting`. Dropping the `{target}` segment and sending `GET` produces `Page<BetaPluginInstallationSetting>`. The Anthropic Rust SDK names these beta calls `update(InstallationSettingUpdateParams)`, `remove(InstallationSettingRemoveParams)` and `list(InstallationSettingListParams)`. The deleting method is `remove`, not `delete`, and all three sit on `client.beta().organization().plugins().installation_settings()`.

```rust
// params: InstallationSettingRemoveParams; returns BetaDeletedPluginInstallationSetting
client.beta().organization().plugins().installation_settings().remove(params).await
```